A developer maintaining a podcast show-notes generator keeps a spreadsheet with one row per Claude API feature and a column headed "kept for how long?". He has been guessing a single number and pasting it into every row.

Anthropic documents this per feature, so a guess is unnecessary. Each feature's documentation page states what data is held. Where a specific time to live (TTL) applies, meaning the period after which the data is purged, the page gives that duration too.

The general commitment behind those figures is that Anthropic purges retained data on the shortest practical TTL. It also aims to give customers control over how long data is kept.

To fix the spreadsheet, he opens the page for each feature the generator uses and copies what it holds, adding a duration only where the page names one.